**Earlier thinking blocks disappear from Claude Code requests**

When past thinking blocks vanish from a retried Claude Code request and never return in subsequent ones, while fresh responses go on including thinking, the client is recovering from an upstream error. One trigger is a `400` with this wording, passed back by the LLM gateway:

```text
bound to a different conversation
```

That message is one form of a rejected thinking signature, and dropping the earlier blocks for good is how Claude Code responds to that rejection.